**Questions before moving a Claude Enterprise MCP tunnel to a new cluster**

An MCP tunnel in Claude Enterprise moves by adding an install (a copy of the tunnel stack on another cluster or host) and then removing the old one. For a while both installs run, which raises these questions.

*Can the new cluster reuse the old cluster's connect token?*

The best practice is one connect token per install. With separate tokens, revoking the old cluster's token leaves the new cluster connected. If the two do share a token, it has to be kept through the removal and replaced on the remaining install afterward.

*Does a setup token for the new cluster change anything on the tunnel?*

Yes. Any install with a setup token adds a certificate authority (CA) to the tunnel, and the ceiling is two CAs per tunnel. If the old cluster also used a setup token, the tunnel is at that ceiling while both CAs are present.

*How do I avoid filling both places?*

Share your own CA between the clusters. That keeps room for a CA replacement.

*What happens to the old cluster's CA once the move is done?*

An Owner matches its fingerprint and revokes it under **Certificates**, but only if nothing else uses it. A CA that a remaining install or added host relies on, or still has to move to, stays. Revocation makes requests fail immediately on any install still using that CA, until an Owner adds it again or you replace it.

*Which install receives traffic during the overlap?*

Either one, since any connected tunnel client can receive a request. Both installs need the same routes, and each MCP server must accept a request for a session that started through the other install.